Next quarter's OKRs (Objectives and Key Results) and any data-driven changes to product strategy come out of a strategic assessment attended by leadership, design, engineering and product. Over 60-90 minutes, the group scores the OKRs of the quarter, examines how every L1 health indicator trended, compares results year over year, considers market and competitor moves, and discusses what did and did not work. This meeting is the Quarterly Business Review, one of three review cadences laid out by the metrics-review skill in Anthropic's product-management plugin.